Halfway through a long conversation about a staining protocol, a lab technician named Oyelaran notices that Claude's reply refers to a spreadsheet he attached at the start. He had assumed it only looked at his latest message.

What he is seeing is context. In a Claude chat, context is everything Claude reads before it replies: the user's message, the rest of the conversation, and any files attached to the chat. His spreadsheet and his earlier messages are all part of it.

In practice, Oyelaran can inform an answer in three ways: by writing the detail in his message, by relying on what he said earlier in the same chat, or by attaching a file. The Claude Academy course AI Fluency for Scientists (beta) teaches this in lesson 7, "Give the AI the right context."